**Q: Schema tools in the Sanity connector for Claude: which ones?**

There are three with "schema" in the name: `deploy_schema`, `get_schema` and `list_workspace_schemas`. As the names indicate, one deploys a schema, one gets a schema, and one lists workspace schemas. They belong to the 24 tools shown for the Sanity connector in the Claude marketplace. Schemas also appear in the connector's description, which says that users can set up entirely new Sanity projects, including schemas, content and configuration, just by chatting with Claude.